`git worktree remove` is the command for manually deleting a worktree that Claude Code's periodic cleanup sweep leaves in place. A worktree is a separate git working directory, and the sweep keeps one in cases such as when it still holds changed files or unpushed commits. Add `--force` to the command when the worktree contains uncommitted changes or untracked files. Should git decline because the worktree is locked, run `git worktree unlock` on that worktree first and then repeat the removal.